Scanned PDFs are the case for which the PDF skill in the research-agent demo of anthropics/claude-agent-sdk-demos falls back to optical character recognition (OCR). Its REFERENCE.md covers this under the troubleshooting heading "Text Extraction Issues", where the approach is to turn the PDF into images and recognize the text in them. Two imports set up the work:

```python
import pytesseract
from pdf2image import convert_from_path
```

The conversion to images comes from `pdf2image`, and the recognition comes from `pytesseract`.